**If someone types while my agent is running a tool, I tack their text onto the tool output. That's the simplest way, right?**

It's the placement to avoid. Claude Sonnet 5.5 is trained to resist prompt injection through tool results, and user text inside a `tool_result` block is what it misreads as injection most often. The model may ignore the message or ask the user to confirm it.

Deliver mid-turn input as part of a user turn instead. On the Claude API, take the user message that carries the `tool_result` blocks and append the person's words as a separate text block at the end:

```text
user message
  tool_result block
  tool_result block (last)
  text block: the user's words
```

The text block goes after the final `tool_result`, never within one.